UpdateDeployment changes the configuration of a scheduled deployment that already exists in Claude Managed Agents (beta). A scheduled deployment runs an agent on a recurring cron schedule. The operation differs from CreateDeployment in its path, which ends with the deployment's ID:

```
POST /v1/deployments                    # CreateDeployment
POST /v1/deployments/{deployment_id}    # UpdateDeployment
```

The shorter path makes a new scheduled deployment, and the longer one edits a current one. Archiving ends the ability to edit, because an archived deployment is immutable.